Telling breakout rooms apart and tying them back to one meeting take two different identifiers in the Zoom Apps SDK. To know which room a user is in, an app needs the value that is unique to each room and changes on a move to a breakout room; that is `meetingUUID`. To group all breakout rooms under the main meeting, it needs the original meeting's UUID, which is `parentUUID`. The Zoom plugin for Claude describes both in its breakout room guide and sends both in its registration example:

```javascript
body: JSON.stringify({
  roomUUID: meetingUUID,
  parentUUID: context.parentUUID || meetingUUID,
})
```